The `Active matter:` line is how the `matter-workspace` skill, in the regulatory-legal plugin of Anthropic's claude-for-legal repository, records which matter is active. It sits under `## Matter workspaces` in the practice-level CLAUDE.md, the practice profile, and the skill calls it "the single source of truth". No separate state file exists. The `switch` subcommand edits the line to name another matter. The `none` subcommand sets its value to:

```
none — practice-level context only
```